**I've installed Claude Code with npm, then Homebrew, then the native installer. Extra copies are harmless, aren't they?**

They can cause trouble. Multiple Claude Code installations on one machine can lead to version mismatches or unexpected behavior, so keep only one.

The recommended one to keep is the native install, which lives at `~/.local/bin/claude` on macOS and Linux and at `%USERPROFILE%\.local\bin\claude.exe` on Windows. Since you're on a Mac with Homebrew, see what's in your PATH with `which -a claude`, then remove the extras:

```bash
npm uninstall -g @anthropic-ai/claude-code
brew uninstall --cask claude-code
```

If the Homebrew cask you installed was `claude-code@latest`, substitute that name in the second command.